Ingrid's assistant app connects to two servers. The large one returns prompts in batches and works well. The small one returns its six prompts in a single reply, and her app throws an error because it expects a continuation token in every response.

In Model Context Protocol (MCP) pagination that token is `nextCursor`, and it is optional: a server includes it if more results exist. Specification version 2026-07-28 gives clients two matching guidelines. They SHOULD treat a missing `nextCursor` as the end of results, and they SHOULD support both paginated and non-paginated flows. One loop covers both of Ingrid's servers. After each `prompts/list` response, her app checks for `nextCursor`, requests another page if it is there, and finishes if it is missing. An empty string does not count as missing, since it is a valid cursor.